When its exempt misclassification flag fires, the termination-review skill in Anthropic's employment-legal plugin has Claude state the approximate exempt salary threshold for the employee's state and tag the figure `[model knowledge — verify]`. Before termination, Claude routes the matter to another skill for the duties-and-salary classification check:

```
/employment-legal:wage-hour-qa
```

Claude is told not to suppress the flag because a title "looks managerial." The skill's reasoning is that the whole premise of a misclassification claim is that titles lie.